**Finding a telemetry destination's last error and last success**

To look up the last error on a telemetry destination, along with the error and success timestamps, list the organization's destinations through the Claude API and read `last_error`, `last_error_at` and `last_success_at`. The example response of List Telemetry Destinations (`GET /v1/organizations/telemetry_destinations`) nests these three fields two levels inside the destination, under `delivery_health.traces`:

```
delivery_health.traces.last_error
delivery_health.traces.last_error_at
delivery_health.traces.last_success_at
```